**The `traces` block in `anthropic_telemetry_destinations`**

`traces` is a read-only nested block on every item that the `anthropic_telemetry_destinations` data source returns in the Anthropic Terraform provider, which is in public beta. It holds a telemetry destination's settings for the traces it receives. The block has four attributes: `content_mode` is a String, `enabled` is a Boolean, `endpoint_url` is a String, and `max_content_bytes` is a Number.

```
items.traces.content_mode       (String)
items.traces.enabled            (Boolean)
items.traces.endpoint_url       (String)
items.traces.max_content_bytes  (Number)
```